Priya is building a small scheduling tool where each signed-in person connects their own Zoom account. When her code asks Zoom for the person's profile by email address, it gets a 404 with code 1001 and the message "User does not exist: user@example.com".

The REST API common-errors reference in the partner-built Zoom plugin for Claude, in Anthropic's knowledge-work-plugins repository, names the cause: passing a `userId` in a User OAuth app. In that kind of app, the `me` keyword goes in the path where the user identifier was, and the request carries the user's Bearer token.

```javascript
// WRONG (User OAuth app)
fetch('https://api.zoom.us/v2/users/user@example.com', {
  headers: { 'Authorization': `Bearer ${userToken}` }
});

// CORRECT (User OAuth app)
fetch('https://api.zoom.us/v2/users/me', {
  headers: { 'Authorization': `Bearer ${userToken}` }
});
```

Priya swaps the email address in her URL for `me`.